An organization that wants to list, attach or detach Claude Tag Bundles programmatically must be a Claude Enterprise organization, because the Claude Tag API is offered to no other kind. A Bundle here means a named set of access that Claude gets in a Slack channel or workspace. These endpoints are still in beta, and the beta header that goes with them is `experimental-claude-tag-2026-10-21`.